A backend engineer at a tutoring company wants a server that receives live meeting data from Zoom, and she assumes one socket will carry everything. Her design review stalls when a colleague asks where login and control messages go.

The RTMS connection architecture reference in the Zoom plugin (in the partner-built folder of the GitHub repository anthropics/knowledge-work-plugins) describes a two-phase WebSocket design. Zoom RTMS separates the control plane from the data plane. The control plane is a signaling WebSocket to Zoom's Signaling Server, covering the handshake, start/stop commands and heartbeats. The data plane is a media WebSocket to Zoom's Media Server, carrying audio, video and transcript data.

Her server therefore needs two kinds of socket: a signaling socket opened in Phase 1 and a media socket opened in Phase 2. Both servers sit inside the Zoom RTMS backend.